Noticing a `cancelled` field in the type definitions, Diego writes a banner for his writing assistant that should read "messages discarded" after the user presses Stop. The banner never appears.

In the TypeScript Agent SDK, the interrupt receipt type `SDKControlInterruptResponse` is `{ still_queued: string[]; cancelled?: string[] }`. The `cancelled` list is filled when the `interrupt` control request has `cancel_queued: true`, which also cancels the pending messages. The SDK's `interrupt()` method never sends `cancel_queued`, so receipts it resolves with don't carry `cancelled`.

Because Diego calls `interrupt()`, he should read `still_queued` alone (receipts require Claude Code v2.1.205 or later). Setting `cancel_queued: true` is open to a client that drives the CLI's control protocol directly, on a CLI advertising `interrupt_cancel_queued_v1`, which Claude Code v2.1.219 and later does.